**New to this: we registered our bucket for Claude's customer-owned storage, but pointing a workspace at it gives `storage_not_attachable`. What should I check?**

There are two usual causes for this Admin API error in Enterprise Frontier Safeguards (EFS, in beta). Either the Amazon S3 bucket isn't activated yet, or `external_storage_id` doesn't name External Storage in your organization. An External Storage is Anthropic's record of your bucket, not the bucket itself.

Activation asks Anthropic to check your setup. In Python:

```python
client = anthropic.Anthropic()

storage = client.beta.organization.external_storage.activate(
    "estrg_01SDCCSbTxrXDpWc1phhtcfK"
)

print(f"status: {storage.status.type}")
```

If the checks pass, the status becomes `available`. Activate the bucket or correct the ID, then send the attach request again. When the error's `message` names some other reason, contact your Anthropic account team.